**Where do I see how many tokens a dream used? Everything I log is zero.**

*Also, `model` came back looking different from what I sent.*

Token counts for a Claude Managed Agents dream (research preview) live in the resource's `usage` object, which has four fields: `input_tokens`, `output_tokens`, `cache_read_input_tokens` and `cache_creation_input_tokens`. All four are 0 in the create response. They update as work progresses while the dream is `running`, so retrieve the dream again before logging.

The `model` difference is expected. The request takes a plain string such as `"claude-opus-5-6"`, and the resource returns an object:

```json
"model": { "id": "claude-opus-5-6" }
```

Read the nested `id` to get the name. The resource also echoes the `inputs` and `instructions` you submitted.